**`succeeded` is not a schema guarantee**

`succeeded`, in the Claude Message Batches API, says that a request was successful and that its result includes the message. For requests that use structured outputs, where the response is meant to match a schema you supply, the label alone isn't enough: in rare cases the result might not match that schema. Check the message's stop reason before using it. On models later than Claude 5.5, a stop reason can tell you when a mismatch occurred.